Devon is a second-year student with three job postings bookmarked and no idea what to do first. He keeps rereading the requirement lists, but they don't tell him which skills to build this semester or whom to talk to.

Claude fits this kind of career planning. Devon gives it three things in one message: his resume, his career goals, and links to the postings he is aiming for. Claude then analyzes the resume against those roles and maps out skill gaps, timelines, people to contact and specific next steps.

A prompt could read: "I'm a sophomore targeting these three roles [links]. Analyze my resume against them and show me what's missing, when to work on it, and who I should reach out to." Claude also brings knowledge of job markets, industry trajectories and skill trends that job postings alone don't make obvious.